Stripping tagged passages before scanning a transcript is unsafe, because a person can write the same tags that Anthropic's servers use. The tags also fail as a full inventory of server-added text: in any remote session returned by the Compliance API to a Claude Enterprise organization, a `user` message can contain text added for Claude, part of which is left out while the rest is not always marked. Review the contents of `<system-note>` and `<session-context>`, the tags seen in Claude Tag and the new projects experience, along with everything else.